The sequencing run finished on Monday, but Hye-jin, a developmental biologist, is still waiting for someone with computational skills to look at her single cell data. Down the hall, the core lab that produced it has a queue of samples from other groups to get through.

Both of them can use the 10x Genomics integration in Claude for Life Sciences. It turns single cell and spatial analysis into a simple, conversational workflow. Hye-jin can analyze her own sequencing data by talking it through with Claude, and the core lab can quickly perform batch processing on its backlog.

One condition matters for setup: 10x Genomics is available as a Desktop Extension, which is accessed in the Claude Desktop App. Hye-jin and the core lab staff therefore start by downloading that app.